**Q: Token and time numbers for Run 3 of the Claude Code Migration Kit?**

The kit's RUN-NOTES.md gives these figures from session receipts for Run 3, the C → Rust run on 2026-06-11 that translated 7 files into 2,513 lines of Rust:

- **Step 3:** about 2.04M subagent tokens, 35 agents, about 21 minutes.
- **Step 4 fixers:** about 0.51M tokens, 12 agents, about 3.5 minutes.

All subagents in that run used what the notes call the mid-tier model. The target repository's own artifacts, such as cost logs and scenario lists, live in the run repository rather than in the kit.